After an upgrade went wrong, a wedding planning service tried redeploying its previous version of self-hosted Claude Managed Agents on Docker Compose, and that attempt failed too. The developer now plans a database restore and wonders which folder to shut the stack down from.

`docker compose down` belongs in the Compose directory where the stack was last started. After a failed redeploy, as here, that's the old release's directory. A team that last started the stack from the new directory would run it there instead.

From that point, the work moves to the old Compose directory and stays there for the rest of the restore. The goal is to have only the database running, so the developer starts just that service:

```bash
docker compose up -d --wait postgres
```

The backup can then be loaded into a second database.